**Q: How many catch clauses does a Claude API call really need, and does their order matter?**

Write one clause for each category of failure that you handle differently, and order the clauses from the most specific subclass down to the base class. The main division is retryable failures (429, statuses of 500 and above, network errors) versus non-retryable ones (other 4xx responses, such as a malformed request). One exception: a 429 caused by a monthly spend cap is not retryable.

The Anthropic SDKs define a distinct class per status so that you can branch this way, and a single broad catch-all discards that information. This chain shape holds for `except` in Python, `rescue` in Ruby, `catch` in Java, C# and PHP, and `instanceof` checks in TypeScript. Go and Rust are the two SDKs where it does not apply.